**Q: I asked Claude Code to look for uses of an old function before I delete it. Nothing was listed, just `The search failed, so this is not a "no matches" result: matches may exist`. Safe to delete?**

No, this result doesn't show that. The message means the search itself failed, which differs from a search that ran properly and found nothing. Claude Code says so explicitly: matches may exist. Your function could still be called somewhere in the code, so don't read the empty output as proof that it's unused. You need a search that actually completes before you can conclude that nothing matches.